Picture a Claude Sonnet 5.5 session running at `medium` effort with no up-front thinking, where the application tries to raise one turn to `high` and receives a 400 error. The cause is the combination of `thinking: {"type": "between_tools"}` and a per-message `output_config.effort` (in beta) that doesn't match the current level. Effort stays fixed for the whole conversation in that mode. The Claude API setting that permits turn-by-turn effort changes is adaptive thinking.